Leila, a developer at a property management firm, is documenting the integrations her colleagues use. For the link between their AI assistant and the customer database, she needs the exact names of the tools it exposes, and she expected a long list, given how much it can do.

The list is short. The Zoho CRM connector's listing in the Claude marketplace names four tools:

```
ZohoMCP_executeTool
ZohoMCP_getFeatures
ZohoMCP_getSchema
ZohoMCP_listTools
```

All four share the `ZohoMCP_` prefix. The same listing describes the connector's capabilities in four areas: insights through queries, record management, customization of modules, fields and layouts, and workflow automation. Leila can copy the four tool names exactly as written into her entry for the Zoho CRM connector for Claude.